A general counsel receives a law firm's client alert saying an agency has finalized a new rule, and wonders whether he can rely on the summary in his board memo. The Regulatory Source Catalog for the reg-feed-watcher skill, part of the regulatory-legal plugin in Anthropic's claude-for-legal repository, sorts sources into two tiers that settle the question. A *Primary* source is the regulator itself. A *Secondary* source is a commentator, aggregator or law firm that summarizes primary sources. The client alert is Secondary. The catalog's instruction is to "always trace a secondary source back to the primary before treating it as authoritative." For the memo, that means finding the agency's own publication of the rule and checking the alert against it before he relies on what the alert says.